`GET /v1/sessions/{session_id}/resources` returns all resources attached to a Claude Managed Agents session (beta), such as mounted files. The Python SDK exposes it as `client.beta.sessions.resources.list()`, and the CLI as `ant beta:sessions:resources list`. Results arrive in `data`, where every entry has an `id` and a `type`.

```python
listed = client.beta.sessions.resources.list(session.id)
for entry in listed.data:
    print(entry.id, entry.type)
```